**Instructing a parallel worker to verify and report**

Workers in a Claude API fan-out are each given a narrow role: one subtask, facts checked through the bash tool, and results delivered without a running narrative. Anthropic's orchestration-mode example in Python spells out these expectations, and adds a finishing rule that the worker ends by calling `report_findings`, the example's custom reporting tool, a single time. The text closes with "Return findings, not narration." It is stored in the variable `subagent_system` and passed as the `system` argument.

```python
# argument in each subagent's client.messages.stream(...) call
system=subagent_system,
```